"Generated without the Learning Commons Knowledge Graph. Standards and misconceptions reflect general best practice." A teacher who finds this footer on a lesson plan is looking at one written while the Learning Commons standards connector was unavailable. In that situation Claude is directed to work from its best knowledge, and it must neither make up citations to the Knowledge Graph nor credit content to curriculum materials it never saw. The footer and both prohibitions come from Step 2 (Ground in standards) of Anthropic's `k12-lesson-plan-creation` skill.